Finding your checkout on a new branch after shipping from the default branch is expected in Claude Code: the command creates that branch and moves you onto it. This belongs to the stage that precedes Claude's review, when your changes can be committed, the branch pushed, and the pull request opened under your identity. The command responsible is `/ship`. It behaves differently in some cases, such as a public repository, where it makes no commit.